In Anthropic's k12-teacher-skills repository, the k12-check-for-understanding skill carries a data-use guardrail for the math checks it builds. Curriculum guidance and misconception data may inform item design and the wording of next steps, but internally only. The rule reads: "No curriculum, publisher, or research-source attribution appears anywhere in either file or in any chat message." The two files are the student file and the teacher guide. Claude must also write original items and never reproduce retrieved student-facing text, contexts, or teacher notes verbatim.